The `filter[]` query parameter of the Claude API's beta Get Activity Summaries endpoint scopes the daily series to an RBAC (role-based access control) group. Filters are written as `dimension:value`, and `rbac_group_id` is the only dimension supported. Repeating the parameter ORs across groups, up to 100 entries. The endpoint requires a Claude Enterprise plan and a `read:analytics` key. Here `$GROUP_A` and `$GROUP_B` hold group ids.

```bash
curl -G https://api.anthropic.com/v1/organizations/analytics/summaries \
    -H "Authorization: Bearer $ANTHROPIC_API_KEY" \
    -d 'starting_date=2026-09-01' \
    -d "filter[]=rbac_group_id:$GROUP_A" \
    -d "filter[]=rbac_group_id:$GROUP_B"
```